Finance at a phone-repair chain wants to roll its booking-and-warranty assistant back to Claude Opus 4.8, because Claude Opus 5 costs more per conversation and answers no better. The developer changed only the model and left the instructions alone.

That symptom matches Anthropic's support-desk evaluation of 44 tickets, reported August 8, 2026. Prompts written for Claude Opus 4.8 cost 36% more per ticket on Claude Opus 5, and accuracy did not move.

Before rolling back, run a prompt audit: reread the system prompt for habits aimed at the older model, such as "verify twice" or contradictory rules, and remove them. After the audit, Claude Opus 5 cost 14% less than it had before the audit, and correct resolutions rose from 92% to 97%. The 95% confidence interval on that gain runs from 3 to 8 points.